**Two of our users have different logins for the same MCP server. In Claude Managed Agents, does each one need a separate agent with that person's token baked in?**

A token never goes on the agent. Managed Agents (beta, under `$client->beta` in the Claude PHP SDK) keeps MCP configuration and credentials apart. The agent definition holds only the server's name and URL. Credentials are stored in a vault, and each session attaches the vault or vaults holding credentials for the agent's MCP server URLs through `vaultIDs`. You pick the vault when you create the session:

```php
$session = $client->beta->sessions->create(
    agent: $agent->id,
    environmentID: $environment->id,
    asyncTools: ['type' => 'enabled'],
    vaultIDs: [$aliceVault->id],
);
```

Another user's session can reference the same stored agent ID and pass that user's vault instead.